**Follow-up questions that arrive forty minutes apart**

An analyst loads a large document into Claude's system prompt and returns with another question after about forty minutes. The default prompt cache lifetime of 5 minutes is shorter than that gap, while one hour covers it. In the Claude API Python SDK, the fix is to write the system prompt as a text block and mark it by hand with `{"type": "ephemeral", "ttl": "1h"}`. This is manual cache control with an explicit time-to-live:

```python
client.messages.create(
    model="claude-opus-5-6",
    max_tokens=16000,
    system=[{"type": "text", "text": "You are an expert on this large document...",
             "cache_control": {"type": "ephemeral", "ttl": "1h"}}],
    messages=[{"role": "user", "content": "Summarize the key points"}]
)
```